**How a plugin version with a failed scan can still reach members**

A plugin version that failed its content scan is normally withheld from members of a Claude Enterprise organization. It can become servable when someone allows it in claude.ai. Two kinds of people hold that power: owners of the organization, and members with a custom role able to manage **Libraries**. The Plugins API may then show `status` as `completed` and `assessment` as `warn`, keeping the failed scan's `reason`. While that reading holds, serving the version and choosing it as the served version both work.